**Q: What do the urgency labels in the inventory-planner report mean?**

A: They come from comparing days of cover (how long current stock will last) with the vendor's lead time. The inventory-planner skill in Anthropic's Small Business plugin holds that what matters is whether there is still time to order, more than the run-out date itself. It uses four statuses:

- "Past the point of no return" means lead time exceeds days of cover, so the item is already going to stock out, and Claude is told to say so plainly.
- "Order now" means cover is within lead time plus a safety buffer.
- "Order soon" means stock is comfortable, but the item belongs on the next cycle.
- "Fine" means no action is needed.